**I do everything as root on my Linux machine, and when I type `claude-desktop` it quits right away with "Running as root without `--no-sandbox` is not supported". How am I supposed to start it?**

Start it from a regular user account. When `claude-desktop` exits with "Running as root without `--no-sandbox` is not supported", the Claude desktop app for Linux (beta) was launched as root. Log in as a regular, non-root user and launch it from there, either by choosing **Claude** in your application launcher or by running this in a terminal:

```bash
claude-desktop
```

The install commands use `sudo`, but launching Claude Desktop is done as a regular user.